**Finding the bulk entry point on the C# client**

An airline's internal tools team has 4,000 in-flight menu blurbs to rewrite with Claude. One developer has begun sketching a home-made queue class in C# that would hold the prompts and feed them out, and she asks whether the SDK already has somewhere to hand over a whole pile of work.

It does: the Message Batches API, which takes a group of message requests as one submission called a batch. In the Anthropic C# SDK it sits under the `Messages` member of the client, at `client.Messages.Batches`. The client is an `AnthropicClient`, and one line constructs it:

```csharp
using Anthropic;

AnthropicClient client = new();
```

From that object she calls `client.Messages.Batches.Create` to submit the blurbs, `client.Messages.Batches.Retrieve` to check on the batch, and `client.Messages.Batches.ResultsStreaming` to read the rewritten text.